Reading order, emphasis, whitespace and typography are reviewed together when Anthropic's Design plugin critiques a design. The order in which things are read should be clear, emphasis should fall on the right elements, whitespace should be used effectively, and type should create the right hierarchy. The design-critique skill in anthropics/knowledge-work-plugins poses these four points as questions under the heading Visual Hierarchy.